`CLAUDE_CODE_SESSION_ACCESS_TOKEN`, set in Claude Code self-hosted environments (public beta on Team and Enterprise plans), contains the prefix `sk-ant-cc-` followed by a standard three-part JWT:

```text
sk-ant-cc-<base64url header>.<base64url payload>.<base64url signature>
```

Remove the prefix before handing the value to a JWT library. A value that doesn't begin with `sk-ant-cc-` should be rejected. Tokens issued to Anthropic-hosted cloud sessions start with `sk-ant-si-` instead, and a different key set signs them.